**The Recording Pipeline example in `build-zoom-rest-api-app`**

`examples/recording-pipeline.md` is the Recording Pipeline example that ships with `build-zoom-rest-api-app`, the Zoom REST API reference skill in the partner-built Zoom plugin of anthropics/knowledge-work-plugins. The example deals with webhook-triggered downloads of Zoom recordings. It is also the file that the skill's Quick Reference cites for the problem "Recording download fails", alongside the short remedy "Bearer auth + follow redirects": authenticate the download with a Bearer token and let the client follow redirects.